Yusuf operates Claude Code's self-hosted runner. His team has a repository with the same owner and name on two git hosts, plus one whose address path contains odd characters. After an upgrade, a mounted cache volume stopped working for the oddly named one.

Claude Code 2.1.329 (November 19, 2026) changed the runner's clone folders. A second host name's clone of the same owner/name goes here, inside the base folder:

```
_repos/clones/<host>/
```

No clone moved as a result of that change.

Repositories with unusual characters in their address path were changed to clone anew in a new folder. Rules and volumes that name the old folder stop applying, and the old clone stays put. That explains the cache: Yusuf needs to update his volume, and any rules that name the old folder, so they point at the new one.